# Growing a PHP streaming script in three stages

A script that streams from the Claude API often begins by printing and later needs the whole reply. These stages use the Anthropic PHP SDK, v0.5.0 or later, with an existing `$client`.

## Stage 1: print text

```php
use Anthropic\Messages\RawContentBlockDeltaEvent;
use Anthropic\Messages\TextDelta;

$stream = $client->messages->createStream(
    model: 'claude-opus-5-6',
    maxTokens: 64000,
    messages: [['role' => 'user', 'content' => 'Write a haiku']],
);

foreach ($stream as $event) {
    if ($event instanceof RawContentBlockDeltaEvent && $event->delta instanceof TextDelta) {
        echo $event->delta->text;
    }
}
```

Nothing more is needed to show a haiku from `claude-opus-5-6` as it arrives.

## Stage 2: keep the message

To learn how many tokens were generated, replace the loop with one that feeds a `MessageAccumulator`, the SDK helper that assembles events into a message:

```php
use Anthropic\Lib\Streaming\MessageAccumulator;

$accumulator = MessageAccumulator::forMessages();
foreach ($stream as $event) {
    $accumulator->accumulate($event);
}
if (!$accumulator->isComplete()) {
    throw new RuntimeException('The stream ended early');
}

$message = $accumulator->message();
echo $message->usage->outputTokens, "\n";
```

`forMessages()` is the constructor here because the stream came from `$client->messages`; a stream from `$client->beta->messages` calls for `forBetaMessages()`. The exception stops the script from working with a partial result when the stream breaks off, and for that reason it precedes `message()`. The count is read from `outputTokens`, written in camelCase, on the message's `usage`.

## Stage 3: produce a typed object

Suppose the request later returns JSON describing a person instead of a poem, and the script has a `StructuredOutputModel` subclass called `Person` for that data. `parsedOutput()` gives `null` on an accumulated message, so the object is created from the text block, `$block`:

```php
$person = Person::fromArray(json_decode($block->text, true));
```